# Field guide to a `claude-lock.json` entry

Each resource that the `ant` CLI's `ant apply` command (version 1.30.0 or later) creates on the Claude API gets one entry in `claude-lock.json`, the lockfile. Entries sit in the `resources` object, keyed by the path of the file that declared the resource:

```json
"./agents/summarizer.md": {
  "kind": "agent",
  "id": "agent_011CYm1BLqPXpQRk5khsSXrs",
  "version": "1",
  "hash": "d23251c8d99b3613a64f3f8d87f5fad4",
  "stamp": "1"
}
```

**`kind`** names the type of resource, here `"agent"`.

**`id`** is the resource's API identifier. When you want to start a session with this agent, copy the value from here. It matches the ID printed next to the file's status once you approve the first apply.

**`version`** is the recorded version. For agents and skills, `ant apply` compares it with the current version to spot an edit that someone made outside your files.

**`hash`** is a fingerprint of the content that `ant apply` sent most recently. It is how a later run sees that the file itself has been edited.

**`stamp`** covers outside edits for every kind other than agents and skills. It holds an `updated_at` timestamp, which `ant apply` compares on the next run.

Above `resources`, an `origin` object stores `base_url`, `organization_id` and `workspace_id`. The first run announces its destination before it creates anything: the plan says that `./claude-lock.json` doesn't exist yet and lists the credentials (for example, an API key from `ANTHROPIC_API_KEY`), host, organization and workspace.

The lockfile belongs in version control next to the resource files. A later run, whether on a laptop or in CI, reads it to update the existing resources and avoid making second copies. Since the first run writes it into the current directory, make that run from the repository root.